Unset optional fields still appear in the response when an agent is created in Claude Managed Agents (beta), each with an empty value. For an agent given a name, model, system prompt and the pre-built toolset, the relevant part is:

```json
{
  "description": null,
  "tools": [
    {
      "type": "agent_toolset_20260401",
      "default_config": {
        "permission_policy": { "type": "always_allow" }
      }
    }
  ],
  "skills": [],
  "mcp_servers": [],
  "multiagent": null,
  "metadata": {},
  "archived_at": null
}
```

The toolset entry gains a `default_config` that reports its default permission policy, `always_allow`.